Token use for a Claude-powered recycling-rules chatbot keeps creeping up, and nobody on the city's web team added a feature. Opening the prompt shows why. Each tuning round left a sentence or two behind, such as "strive for quality" and "keep residents in mind," and the rule about which bin takes glass is now buried among them.

Eval hill-climbing (`/claude-api hillclimb`) includes a de-fluff pass in every round to prevent this buildup. The pass removes advice that is vague and unfalsifiable, meaning that no transcript could show whether it was followed or broken. Without the pass, such text settles into the prompt like sediment and does two kinds of damage: it costs tokens, and it dilutes the instructions that matter. The glass rule is checkable and stays. "Strive for quality" is not checkable and gets cut.